An events agency's assistant draws on two outside tool servers, one for calendars and one for ticketing, and both offer an action named "create". Staff see "Allow create?" without knowing which system is meant, and they are prompted for actions that never needed a decision.

Claude Managed Agents (beta) marks each call with an evaluated permission. In the C# SDK, a `BetaManagedAgentsAgentToolUseEvent` or a `BetaManagedAgentsAgentMcpToolUseEvent` (a call to a tool on an MCP server) is answered only when that permission is `"ask"`, and the answer is a confirmation. Prefixing the server name tells MCP tools apart.

```csharp
string? permission = e.EvaluatedPermission?.Raw();
switch (e.Value)
{
    case BetaManagedAgentsAgentToolUseEvent call when permission == "ask":
        await Confirm(call.ID, Approve(call.Name, call.Input));
        break;
    case BetaManagedAgentsAgentMcpToolUseEvent call when permission == "ask":
        await Confirm(call.ID, Approve($"{call.McpServerName}/{call.Name}", call.Input));
        break;
}
```

`Approve` is the agency's own decision function, and its `Confirm` helper sends a `BetaManagedAgentsUserToolConfirmationEventParams`.